**Type safety in the email agent demo's UI state system**

Type safety, in the UI State and Components Specification for the email agent demo in `anthropics/claude-agent-sdk-demos`, means full TypeScript support throughout the UI state and component system. UI state is persistent, structured data, and generics give it a type. The `UIStateTemplate` interface, which defines a kind of state, takes a type parameter `T` that describes its `initialState`.

```typescript
interface UIStateTemplate<T = unknown> {
  id: string;
  name: string;
  description?: string;
  initialState: T;
}
```